Reviewing what Claude did during a long debugging session, QA engineer Salma opens Claude Code's transcript viewer. A coworker told her Ctrl+E reveals everything, but on her screen it shows nothing extra, and she isn't sure how to get back out.

Both questions concern the `Transcript` keybinding context, which applies in the transcript viewer. Leaving is handled by `transcript:exit`, and any of its three defaults works: q, Ctrl+C or Escape. The coworker's tip refers to `transcript:toggleShowAll`, bound to Ctrl+E by default, which toggles showing all content.

That toggle applies in the classic renderer only. Salma uses fullscreen rendering, where the transcript viewer doesn't offer a show-all toggle, so assigning the action to another key in `~/.claude/keybindings.json` wouldn't bring it back. Her coworker sees it because he works in the classic renderer.